A helper in a Python grant-proposal outliner reads the token file mounted in its Azure Kubernetes Service (AKS) pod and hands the contents to the Anthropic SDK. The organization registered its Microsoft Entra tenant with Anthropic, so the developer assumed that the file came from Entra.

It does not. The file at `AZURE_FEDERATED_TOKEN_FILE` holds a Kubernetes service account token that the cluster's OpenID Connect (OIDC) issuer signed. On the Entra-mediated path of Workload Identity Federation (WIF), two hops are needed:

1. Redeem the projected token at `https://login.microsoftonline.com/<TENANT_ID>/oauth2/v2.0/token` with a federated `client_credentials` grant, which returns an Entra access token.
2. Give that Entra token to the SDK as the identity token. In Python, `WorkloadIdentityCredentials` accepts a function for this as `identity_token_provider`.

Workloads that already use the Azure Identity client library can get the Entra token from `DefaultAzureCredential` with the scope `api://<APP_ID>/.default`, where `<APP_ID>` is the Claude API audience app registration's client ID.